**Kapture Browser Automation: an overview**

Kapture Browser Automation is a plugin in the Claude marketplace, listed at claude.com/marketplace/plugins/kapture-browser-automation with an "Add to Claude" link. Its one-line description reads: "Control web browsers through the Model Context Protocol using Chrome DevTools."

That description names two technologies. The first is the Model Context Protocol, abbreviated MCP, and the assistants that connect through it are called MCP clients. The second is Chrome DevTools, which is how Kapture reaches the browser. Kapture works through a Chrome DevTools extension, and that extension is what enables AI assistants like Claude to control web browsers.

The listing describes Kapture as a bridge between MCP clients on one side and browser automation on the other. Four kinds of work cross that bridge:

1. Navigating pages.
2. Interacting with elements on a page.
3. Capturing screenshots.
4. Extracting information from websites.

The first two act on the browser, while the last two bring something back from it, either as a picture of the page or as information taken from it.

Kapture is also not restricted to a single connection. Among the key features that its marketplace listing gives is "Support for multiple simultaneous browser connections", which means that more than one browser connection can be active at the same time.